**Q: When I ask the claude-md-improver skill to "audit my CLAUDE.md files", what procedure is it supposed to follow?**

The quality criteria of the claude-md-improver skill, in the CLAUDE.md Management plugin of the anthropics/claude-plugins-official repository, set out a six-step assessment process:

1. Read the CLAUDE.md file completely.
2. Cross-reference it with the actual codebase.
3. Score each criterion of the rubric.
4. Calculate the total and assign a grade.
5. List the specific issues found.
6. Propose concrete improvements.

Scoring begins only after the file has been read in full and compared with the code. The process also continues past the grade, ending with named issues and proposed changes.